**`TelemetryDestinationWorkspace` response fields**

`TelemetryDestinationWorkspace` is the object that the Claude API's Add a Telemetry Destination Workspace endpoint returns. It has four fields. `type` is `"telemetry_destination_workspace"`, `created_at` is the date-time at which the workspace was added to the list, `telemetry_destination_id` is the destination's ID (`tdst_...`), and `workspace_id` is the workspace's ID (`wrkspc_...`). A 200 response has this shape, shown with placeholder IDs:

```json
{
  "created_at": "2019-12-27T18:11:19.117Z",
  "telemetry_destination_id": "telemetry_destination_id",
  "type": "telemetry_destination_workspace",
  "workspace_id": "workspace_id"
}
```